The batching strategy in the docx skill's redlining workflow, its procedure for making tracked changes in Word documents, tells Claude to group related changes into batches of 3-10. Each batch is implemented together in a single script and tested before Claude moves to the next. The skill, an example in Anthropic's article on creating Skills, gives three reasons: a smaller batch makes errors easier to isolate, batching allows incremental progress, and it maintains efficiency.